**`/remote-env` in the Claude Code CLI**

`/remote-env` picks the cloud environment that Claude Code uses for cloud sessions started from the CLI. When no pick exists, Claude Code falls back to the Anthropic-hosted environment if your list has one. Otherwise it uses the first environment in your list that isn't a bridge environment. A bridge environment is an entry that Remote Control registers to represent your own machine rather than a cloud environment.